**`agent.md` and `deployment.md` in the daily-brief quickstart**

`agents/daily-brief/agent.md` and `agents/daily-brief/deployment.md` are two resource files of daily-brief, a Claude Managed Agents quickstart in the anthropics/claude-quickstarts repository that posts a weekday morning brief to Slack. `agent.md` declares the model and tools in its frontmatter (the header block at the top of the file), and its body contains the run steps. `deployment.md` declares the schedule, time zone, budget, vault and memory stores, and its body is the first message.